**Q: I'm making a 1-day API key in the Claude Console for a quick test. Anthropic will email me before it expires, like with any other key, correct?**

No, not for that key. Anthropic does email the creator of a Claude Console API key as its expiration approaches, but keys with a lifetime shorter than 7 days expire without a warning email. A 1-day key falls under that threshold, and so does the 3-hour preset or any custom duration under 7 days. For a key that short, keep track of the end date yourself. Note also who receives the warning when one is sent: it goes to the person who created the key.